A missing connector is not allowed to drop a step from a month-end close in Anthropic's small-business plugin; the instruction to Claude is to request a CSV export in its place. The same skill has Claude follow its checklist in sequence, stop at every gate for the owner's input, and move on only when the step at hand is settled. Getting going takes a connected bookkeeping ledger, one or more connected payment processors, and the words "let's close the month." These rules belong to the month-end-prep skill.